**What platform activities in the compliance feed have in common**

Agent updates, API key creations and prepaid billing upgrades are different events, yet the Claude Compliance API's `GET /v1/compliance/activities` gives them a common set of fields. Code that reads `platform_agent_updated`, `platform_api_key_created` or `platform_billing_upgraded_to_prepaid` should treat `id`, `created_at`, `organization_id` and `organization_uuid` as optional. Of those three types, a top-level `workspace_id`, also optional, is defined on the agent one, as it is on agent-session activities. Every one of them includes an APIActor, UserActor, UnauthenticatedUserActor or one of 9 more actor types, in the field `actor`.